Smartsheet reported that Claude-powered agents handled 30% of its IT helpdesk tickets automatically, which reduced the queue for its support team. Other internal uses of Claude emerged across functions after the company-wide launch of Claude Enterprise. A technical account manager built a predictive churn scoring pipeline connecting Snowflake health data to Smartsheet, and sales teams scaled personalized outreach.